Error handling wrapped only around client construction will miss a missing credential profile in version 13 of the Anthropic C# SDK, which targets Claude API version `2026-10-21`. When code supplies no credential, the environment search is deferred to first use, and it treats a blank `ANTHROPIC_API_KEY` or blank `ANTHROPIC_AUTH_TOKEN` as though the variable were absent. The exception for a nonexistent profile therefore surfaces on the first request. The variable to check in that case is `ANTHROPIC_PROFILE`.